**Application Default Credentials work fine for our Claude calls on one Google Cloud offering. Do I need a different kind of credential for the second one?**

The kind of credential stays the same. Claude Models on Google Cloud (Anthropic managed) and Claude Models on Google Cloud (Google managed) both accept Google Cloud credentials, and Application Default Credentials are included in that.

What doesn't carry over is permission. Access is granted to each offering on its own, through that offering's IAM roles. The Anthropic managed offering uses `roles/claude.admin`, `roles/claude.user` and `roles/claude.viewer`, while the Google managed offering uses Agent Platform IAM roles. Before calling the second offering, grant access through its roles, even though you keep authenticating with Google Cloud credentials.